# How to run, resume and close a tool runner (Anthropic Python SDK)

The tool runner is the beta helper in the Anthropic Python SDK that executes Claude's tool calls for you. These steps assume a `client` and a function `sum` decorated with `@beta_tool`.

**1. Create the runner and iterate.** `client.beta.messages.tool_runner()` returns a `BetaToolRunner`. Each pass through the loop hands you a new `BetaMessage`, the result of one API call.

```python
runner = client.beta.messages.tool_runner(
    max_tokens=1024,
    model="claude-sonnet-5-6",
    tools=[sum],
    messages=[{"role": "user", "content": "What is 9 + 10?"}],
)
for message in runner:
    print(message)
```

**2. Let `stop_reason` steer the loop.** A message that ends in `tool_use` makes the runner execute the requested tools and send their results back. A message that ends in `pause_turn` or `compaction` is sent back unchanged so that the server can resume the turn. Any other stop reason ends the iteration: the runner yields that final message and runs no tools.

**3. Account for the middleware.** If the client has `BetaAutoResumeMiddleware` on it, a `pause_turn` does not always continue. The runner also stops at a `pause_turn` that reached the middleware's limits.

**4. Finish or close after an early exit.** A `break` leaves the loop but does not end the runner. To carry on, call `until_done()`, which resumes the run and returns the final message:

```python
final_message = runner.until_done()
```

If you will not resume the runner, stop it instead. Closing also ends the runner's OpenTelemetry span.

```python
runner.close()
```

The async runner is closed with `await runner.close()`.